**Q: To save tokens on the Claude API I plan to trim old turns and slim down my tool definitions. I've always treated that as harmless cleanup. Anything to check?**

Read Anthropic's Preserved thinking page first. In the `/claude-api cost-optimize` workflow, that page is required whenever the plan includes a lever that edits conversation history, `system`, or `tools`, and your plan touches two of the three.

The page governs which history edits are valid. On models that run the preserved-thinking check, a client-side edit of earlier turns invalidates later thinking. The client-side prune recipes in the guide "Optimizing for cost and intelligence" and in the cost optimization cookbook don't account for this, so following them is no replacement for checking your plan against that page.